Analytics (View) is the admin permission that a custom role needs for the Analytics page on Claude Enterprise plans. The page is opened from Analytics in the user menu rather than from organization settings. View is the only granting level for this area, since Analytics has no "Can manage" option, and the permission applies only to members whose role is set to "Custom."